An unanswered question on a nonconformance report (NCR) should not disappear just because the 8D corrective action report leaves it out. In Claude for Manufacturing, a null `qty_found` therefore remains null with its reason, the shipment check stays open in D3 when the NCR is `escape_possible`, and the wording "at least N" is used in D2 and the customer pack whenever the scope has `qty_suspect_is_minimum`. These three behaviors follow from the root-cause-capa skill's instruction to carry open questions forward.